**Making every gateway user sign in again**

Sometimes the goal is to send all Claude apps gateway users back through sign-in at the same time instead of preserving their sessions. The work starts in the identity provider (IdP), where you revoke refresh tokens. It finishes in the gateway's configuration: put a new secret in place of the entire existing JWT signing value, leaving no old secret beside it, and roll the deployment. The field to overwrite is `session.jwt_secret`.